# How to use three commands from the Claude Sales plugin

The Sales plugin for Claude is a set of ready-made skills for account research, call prep, call summaries, competitive intelligence, pipeline review and forecasting. A team can configure it to its methodology, stages and templates, and can add its own playbooks, plays and qualification framework. Anthropic's Claude for sales page describes three commands in detail.

**1. After a customer call, summarize it.**

```
/sales:call-summary
```

This command works from a Gong or Fireflies transcript. It produces the follow-up email, the next steps, and four structured CRM fields: use case, competition, decision process, and risks. The rep reviews the output and sends it. Anthropic says the record then stays current without an evening of data entry.

**2. Check the health of the pipeline.**

```
/sales:pipeline-review
```

A pipeline is the set of deals a team has in progress. This command pulls the team's open opportunities and flags three kinds of trouble: stalled deals, stage-age outliers, and missing next steps.

**3. Prepare for the forecast call.**

```
/sales:forecast
```

The forecast comes in three cases: best, likely and worst. Each at-risk deal gets one action. Anthropic says the result follows the format leadership expects and is ready for the forecast call.

The three commands differ in scope. `/sales:call-summary` starts from a single conversation and ends with a rep's review, while `/sales:pipeline-review` and `/sales:forecast` are presented together as support for pipeline review and weekly forecasts.